**`agent.thinking` as an `event_deltas[]` value**

`agent.thinking` is a start-only value of the `event_deltas[]` query parameter on Stream Session Thread Events, a beta Managed Agents endpoint in the Claude API. Its preview is a signal that the agent has begun extended thinking. This differs from `agent.message`, which streams `content_delta` fragments. The `agent.thinking` event itself concludes the preview.

```
GET /v1/sessions/{session_id}/threads/{thread_id}/stream?event_deltas[]=agent.thinking
```